To see which AI systems are due for review soon, a lawyer can look beneath the inventory table, where a line reports how many systems are flagged for review within 30 days, next to counts for each risk tier. The table above it gives every system's ID, name, owner, status, EU nexus (its connection to the EU/EEA), role, tier and next review date. A full dashboard, filterable by status, tier, EU nexus or owner, is offered alongside. This is the `list` output of ai-inventory, the EU AI Act skill in Anthropic's ai-governance-legal plugin in the claude-for-legal repository.